# Reference table: where each kind of tool is declared

With the Claude API beta `inline-tools-2026-09-15`, a tool can be declared in the top-level `tools` array or defined later in a `tool_addition` block inside an appended `role: "system"` message. Defining it in the message is a change *by value*. Pointing to an entry in `tools` is a change *by reference*.

| Kind of tool | Where it is declared | How it enters the conversation later |
|---|---|---|
| Known at the first request, needed later | `tools`, with `defer_loading: true` | By reference |
| Not known until mid-conversation | `definition` of a `tool_addition` | By value; `defer_loading: true` is allowed inside `definition` |
| Computer use tool | `tools` | By reference only during the beta |
| Browser use tool | `tools` | By reference only during the beta |
| MCP connector server | An `mcp_toolset` as the `definition`, with connection details in `mcp_servers` | By value, with `mcp-client-2026-09-15` added |

**Computer use and browser use.** Neither can be defined in a message while the feature is in beta, so an agent that might need them declares them in `tools` from the first request.

**MCP servers.** The `mcp-client-2026-09-15` beta header is sent in place of `mcp-client-2025-11-20` and includes it. It is offered on the Claude API and on Claude Models on Google Cloud (Anthropic managed).

**The array as a whole.** Leave at least one entry in `tools` non-deferred; a tool search tool satisfies this. If every tool is deferred, the request is accepted only when it sends the `inline-tools-2026-09-15` header and `messages` holds a `tool_addition` block, and is otherwise a 400. In that accepted case, the first tool defined by value incurs one full cache miss.